`ant apply`, a command of the `ant` CLI, creates the resources for the Linear × Claude Managed Agents quickstart from two files. It reads the agent from `agents/linear-assistant.md`, where the frontmatter is the configuration and the prose is the system prompt. It reads the environment from `environments/linear-assistant.yaml`. The command shows its plan, creates both once the user approves, and writes their IDs to `claude-lock.json`.

```bash
ant apply agents environments
```